Inline visuals are a way Claude, Anthropic's assistant, answers questions in a chat. An inline visual is a diagram, a chart or an interactive piece that Claude builds as part of its answer. It is shaped to the exact question the person asked and sits woven into the explanation around it. Inline visuals are most useful when the concept being discussed has moving parts that text alone can't show, such as how a planet's speed changes along its orbit.